Someone reviewing the policy on the bucket's KMS key won't find Anthropic listed, and won't find the access roles there either; your own account administers that key. Anthropic still operates in Amazon S3 and AWS KMS, because it acts as IAM roles that you created, assuming them from AWS account `804820989669`. This is the access model of customer-owned storage on AWS, the Enterprise Frontier Safeguards (beta) feature that stores Sealed Safety Data in a bucket you own.